After `session.thread_status_terminated`, a thread in a Claude Managed Agents (beta) session accepts no further input. Archiving and unrecoverable errors are two example causes. The event does not always point to a failure, since an advisor thread terminates when its consultation ends. The threads of a workflow run are archived by the server itself.